**Replacing gateway replicas one at a time**

An operator who swaps running replicas for a newer version may ask whether state disappears and who updates the database schema. With Claude apps gateway, the gateway for Claude Code sign-in and inference, nothing is lost in a rolling restart, since the replicas are stateless. The schema change happens at boot and is applied by the newer binary itself. Going the other way, an older binary that meets migrations it doesn't recognize ignores them, although config keys from later releases must be dealt with before rolling back.